**My MCP tool attaches a screenshot of the failure whenever it reports an error. Will Claude get to see it?**

It won't. When a tool reports an error, Claude's MCP connector (beta, Messages API) always leaves its images out, even with the `mcp-client-2026-11-21` header that enables images from remote Model Context Protocol tools. A `text` block noting the omission appears instead.

Successful calls aren't guaranteed delivery either. The API can drop images in cases such as these:

- The image is animated or very small.
- Its format is something other than JPEG, PNG, GIF or WebP.
- The images are too large, or there are too many.

The error case is a firm rule, while these are cases where omission may happen.